**Q: I'm new to all this. I built a chatbot that holds long back-and-forth conversations, and I'd like to know how good it is and make it better. I've got the DeepEval plugin for Claude in mind. Which of its skills fits?**

The skill named `deepeval` fits. In the DeepEval plugin's Claude marketplace listing, it is described as the "DeepEval evaluation workflow for AI agents and LLM applications." It is meant to trigger when a user wants to evaluate or improve an AI agent, a tool-using workflow, a multi-turn chatbot, a RAG pipeline, or an LLM app. A chatbot with back-and-forth conversations is the multi-turn chatbot case, and both of your goals, evaluating and improving, appear in that trigger.